**`strictPluginOnlyCustomization` in Claude Desktop on 3P**

`strictPluginOnlyCustomization` is a managed-configuration enum array in Claude Desktop on 3P (third-party deployments), available since version 19.56994.0. Set to `["mcp"]`, it makes Claude Code connect no MCP server from a repository's `.mcp.json` or sub-agent files, or from a user's Claude Code files. Plugins' servers still run, and servers that users add in the Claude Desktop app still connect. The key also accepts `skills`, `agents` and `hooks`, but only `["mcp"]` has an effect. Claude Code managed settings usually win without `parentSettingsBehavior: merge`.

```json
{"strictPluginOnlyCustomization": ["mcp"]}
```